**Does an existing tunnels integration break on deprecation?**

An integration that already lists MCP tunnels through Anthropic's Admin API does not stop working right away. During the migration window it can go on calling the deprecated `GET /v1/organizations/tunnels` endpoint, provided it holds the `org:manage_tunnels` scope and sends the header `anthropic-beta: mcp-tunnels-2026-05-19`. The support is temporary, since removal of the endpoint follows the window. The superseding path, `/v1/tunnels` on the Claude API, takes a different header value (`mcp-tunnels-2026-06-22`) and a different scope (`workspace:manage_tunnels`).